Ibrahim is drafting his team's list of permitted tool servers for Claude Code. To be thorough, he writes each item with a label, a launch command and an address all together in one object.

That shape is wrong for `allowedMcpServers`, the allowlist of MCP servers users can add. Each entry in the array is an object with exactly one key, chosen from three:

- `serverName`: a string limited to letters, numbers, hyphens and underscores
- `serverCommand`: an array of the command and its arguments, matched exactly
- `serverUrl`: a URL pattern with `*` wildcards

```json
{
  "allowedMcpServers": [
    { "serverCommand": ["npx", "-y", "@modelcontextprotocol/server-filesystem"] },
    { "serverUrl": "https://mcp.example.com/*" }
  ]
}
```

Mixing kinds has consequences. With any `serverCommand` entry present, a stdio server must match a `serverCommand` entry, and with any `serverUrl` entry present, a remote server must match a `serverUrl` entry.